**Q: I write Claude Code mods and want to copy Replay Theater's recording approach. My guess is that it listens on `tool.call` and always forwards the call. Is that it?**

Yes. The Replay Theater mod records each edit from the `tool.call` hook and always passes the call on with `next(e)`. That fits its role as an observer that never blocks, changes or delays an edit.

A second pattern sits alongside it. The mod groups work by turn using `turn.start` and `turn.complete`, and it skips subagent turns when doing so. Skipping those turns doesn't drop their edits, because edits made by subagents are included in the main turn's replay. Both patterns are among those that the mod, in the anthropics/claude-code-playground repository, is meant to demonstrate.